An app's service account doesn't need the admin role to do its work on Claude Models on Google Cloud (Anthropic managed). Whether it manages skills, files, batches or Claude Managed Agents resources, counts tokens, or sends messages, one project-level grant made with the gcloud CLI is sufficient:

```bash
gcloud projects add-iam-policy-binding my-project-id \
  --member="serviceAccount:my-app@my-project-id.iam.gserviceaccount.com" \
  --role="roles/claude.user"
```

The role bound here is Claude User, `roles/claude.user`.